An aerospace supplier's quality lead uploaded her quality manual near the start of setup. A few topics later the conversation turns to standards, and she braces to type out the certification details that are already in the manual.

The `onboarding` skill of the Claude for Manufacturing plugin is written to spare her that. Step 2 of its interview is the document drop, where documents are collected in bulk. Any later question that a Step 2 document already answered is to be asked as "confirm or correct", and Claude is to name the file the answer came from. The skill's own example reads: "Your quality manual says AS9100 Rev D, certificate expiring March 2027 — still right?" She either agrees or fixes the value. The skill instructs Claude never to ask a user to retype what they just handed over.